**Q: New here. The Claude for commerce examples all use made-up store data. Is there any tooling that helps me get an agent working on my actual store's systems?**

Yes. The retail, travel, telecom, and entertainment examples run over fictional data, but the blueprint also ships with a Claude Code plugin meant for your situation. The plugin treats your clone of the repository (github.com/anthropics/commerce-agents) as its reference and builds a commerce agent against your own systems, following the same design as the reference shopping agent (for customers) and merchant agent (for people running the store).

Clone the repository, then follow the plugin installation instructions in its README. Keep in mind that Claude for commerce is a reference implementation to fork and adapt. It is not a supported product or a hosted service.